A frontend developer is building a timeline of what a tutoring agent remembered about lesson plans. The entries load, with dates and paths, but the text of each note is empty, and she suspects the notes were lost.

The null text comes from the default view. She calls List Memory Versions on Amazon Bedrock, a beta Claude API endpoint, without the `view` query parameter, which controls whether `content` is included. List operations default to `view=basic`, so every version returns `content: null`. The documented example response shows this while the digest and size remain populated:

```json
{
  "content": null,
  "content_sha256": "ba7936d94c84d948a2232088f78228f175df6a8353b2d5bc9228eee5794a0024",
  "content_size_bytes": 28
}
```

Adding `view=full` to the request includes the text, at a maximum of 20 versions per page. Even then, `content` stays `null` for versions whose `operation` is `deleted` and for redacted versions.